**Design Note: A Medicare Policy Watch Built on Claude's CMS Coverage Connector**

*Goal.* A compliance officer or healthcare administrator needs to stay current with Medicare Part B coverage changes that affect the organization. Claude's CMS Coverage connector supports this by monitoring three kinds of change: new National Coverage Determinations (NCDs, nationwide policies), recent updates to Local Coverage Determinations (LCDs, regional policies) and proposed LCDs.

*Recent changes.* Two helper tools exist for monitoring, `whats_new_national` and `whats_new_local`. A broad opening prompt is:

> What Medicare coverage policies have changed in the last 30 days?

*Regional focus.* LCDs come from Medicare Administrative Contractors (MACs), so the officer needs to know which contractor is relevant. The helper `get_contractors` identifies MACs by region, and a follow-up prompt narrows the view:

> Show me recent LCD updates for my Medicare contractor

*Pending local changes.* Proposed policies can be reviewed too:

> Are there any proposed LCDs for laboratory testing that I should review?

*National background.* Four national tools add depth. `search_ncds` finds the official nationwide policies, and `search_nca_cals` tracks coverage analyses and letters. Advisory committee discussions are found with `search_medcac_meetings`, and clinical evidence reviews with `search_technology_assessments`. A specialty-level prompt might be:

> Have there been any new NCDs published for cardiovascular procedures this quarter?

*Drug exclusions.* For drug questions, the remaining helper, `sad_exclusion_list`, checks self-administered drug exclusions.

*Limits of the design.* This watch sees Part B only. Changes to Part D formularies or Part A inpatient hospital coverage are outside the connector.